The single biggest contributor to better quality at AirOps was context management, according to the marketing content platform's CEO, Alex Halliday. AirOps splits off subtasks like research, drafting and evaluation and runs them in isolated context windows, using the Claude Agent SDK's sub-agents, which Halliday described as a must-have. Where a workflow needs deterministic behavior or a validation step at a particular point, and autonomy everywhere else, the mechanism AirOps uses is hooks.